Halfway through planning a multi-week home renovation, users of a budgeting assistant can tap a menu to change models. The developer wonders whether a chat begun on Claude Opus 5.6 keeps the model's earlier cost reasoning when the user picks Claude Fable 5.2. No error shows up in testing.

The missing error proves nothing here. Claude Fable 5.2 can't read thinking blocks, the stored reasoning from earlier turns, that Claude Opus 5.6 produced. The API drops them without an error. If a conversation depends on its earlier reasoning, let it finish on `claude-opus-5-6`, for example by offering `claude-fable-5-2` only for new chats. The opposite move is different: a conversation that switches from Claude Fable 5.2 to Claude Opus 5.6 keeps the reasoning, so the menu can allow that direction mid-chat.